A sign-off like "let me know if you'd like me to dig into any of these" has no place after the follow-up questions that Claude appends to a substantive answer. Those questions, known as the nudge, are meant to close the reply, so nothing further is written below them. The instruction appears in the output format of discernment-nudge, a skill in Anthropic's anthropics/skills GitHub repository.